**Why a growing payload does not drain the countdown**

Each request in a tool-calling loop on the Claude API is larger than the last, because the client sends the whole conversation again. Those repeats are not charged a second time against the advisory token allowance for the turn. Only freshly generated tokens and previously unseen content reduce it. The allowance that counts this way is the task budget, set through `output_config.task_budget`. It is a beta feature (header `task-budgets-2026-03-13`) on supported models, including `claude-opus-5-5` and `claude-sonnet-5-6`.